Letting the server handle fallbacks after a refusal needs both a parameter and a header, because this Claude API feature is in beta. The request goes through the beta messages call and carries `fallbacks` along with the beta header `server-side-fallback-2026-07-01`. Java developers express the pair on the beta `MessageCreateParams.builder()`: the parameter comes from `.fallbacksDefault()`, and the header comes from `.addBeta(...)` with `AnthropicBeta.SERVER_SIDE_FALLBACK_2026_07_01`.

```java
// on the beta builder, sent with client.beta().messages()
.addBeta(AnthropicBeta.SERVER_SIDE_FALLBACK_2026_07_01)
.fallbacksDefault()
```